**Why a short dictation isn't sent in Claude Code**

Saying one or two words and tapping to stop leaves those words in the Claude Code prompt instead of sending them to Claude. This guards against accidental taps, which could otherwise send a stray word. Automatic submission happens only when the transcript reaches three words, a count that also applies to the individual words of a Japanese transcript. The rule is the three-word threshold of voice dictation's tap mode. In shell mode on v2.1.333 or later, even a longer transcript is held until the user presses `Enter`.